**Anatomy of a triage reference: the card-declines example in oncall-kit**

A triage reference is a document that tells an on-call responder how to recognize, classify and escalate one class of failure. Anthropic's GitHub repository anthropics/oncall-kit includes a sample at `examples/run1-webshop/references-card-declines.md`. The file is fictional. It belongs to a made-up web shop and shows what Phase 1 (Mine) of oncall-setup drafts from past incidents, so every incident, team and figure in it is sample data.

The document has five parts, in this order:

1. **Symptoms.** Three signs point to a card-decline incident: the decline rate is above baseline on the "Payments SLO" dashboard, support reports of "card doesn't work" cluster in time, and checkout conversion dips while traffic stays flat.
2. **First checks (in order).** These are numbered diagnostic steps.
3. **Correlation table.** Its columns are "If you see", "And", "It usually means" and "Then". Every row records how often the pattern was seen and which incidents support it, as in "seen 5×: INC-311, 318, 322, 340, 347".
4. **Known causes.** This part points to the `#card-declines` tag in `lessons.md`, which holds 14 entries in the example.
5. **Escalation.** A sustained decline-rate breach, as ONCALL.md defines it, earns page severity.

The escalation part also gives each fix an expected time window: about 15 minutes for a failover and about 10 minutes for a rule rollback in the fictional shop. When a fix overruns its window, the reference concludes that the classification is wrong. The responder then repeats the first checks with the branches that were ruled out earlier put back in.